One workload may call for deeper thinking while another cares more about latency or cost. The control that a developer sets per workload for these concerns is the effort parameter. Left unset on the Claude API, it falls back to a model-specific default. Claude Fable 5.2 and Claude Sonnet 5.5 run at `high`, while Claude Haiku 5.5, Claude Opus 5.6 and Claude Sonnet 5.6 run at `medium`.